No prefix break occurs from a per-model `system` prompt or tool set when the Claude API has nothing to compare on the other model's thinking blocks. That happens if the model serving the turn is unable to read them, because unreadable blocks never reach the check that earlier history is unchanged. It also happens if the blocks are readable but hold no record of the conversation they were produced in. The second condition, a missing conversation record, was observed with Claude Opus 5.